**Inventory: which values may cross into a per-session sandbox**

An agent's commands can read the environment variables of the worker that runs its session. For a self-hosted sandbox in Claude Managed Agents (beta), every forwarded variable is therefore something the agent can see, and the set should stay small.

A Python deployment has two halves. The host runs `client.beta.environments.work.poller()` with the environment key and claims sessions. The sandbox runs `EnvironmentWorker.handle_item()` on a plain `AsyncAnthropic()` client. The poller yields `BetaSelfHostedWork` objects, a type imported from `anthropic.types.beta.environments`, and three of the forwarded values come from them.

| Value | Origin | Crosses? |
| --- | --- | --- |
| `ANTHROPIC_WORK_ID` | `work.id` | Yes |
| `ANTHROPIC_SESSION_ID` | `work.data.id` | Yes |
| `ANTHROPIC_WORK_SECRET` | `work.secret or ""` | Yes; the worker authenticates with it |
| `ANTHROPIC_ENVIRONMENT_ID` | Host environment | Yes |
| `ANTHROPIC_BASE_URL` | Host environment | Only when set on the host |
| `ANTHROPIC_ENVIRONMENT_KEY` | Host environment | No; it gives access to every session in the environment |
| Your API key | Host | No |

The launcher enforces the table by separating two things. It builds `env = os.environ | {...}` with the three work item values, and this merged mapping goes to the `docker` command on the host. The container gets only the names in an allowlist:

```python
names = (
    "ANTHROPIC_ENVIRONMENT_ID", "ANTHROPIC_WORK_ID", "ANTHROPIC_SESSION_ID",
    "ANTHROPIC_WORK_SECRET", "ANTHROPIC_BASE_URL",
)
forward = [arg for name in names for arg in ("-e", name)]
launcher = await asyncio.create_subprocess_exec(
    "docker", "run", "--rm", "--detach", *forward, "your-image", env=env
)
```

A launcher for a platform other than Docker follows the same table: the session's secret goes in, and both keys stay out.